The client-report skill, which generates client-facing performance reports in Anthropic's anthropics/financial-services repository, includes a compliance checkpoint in its important notes. The instruction reads: "Review for compliance approval before first distribution of a new template". It is tied to the first time that a new report template goes out.